**Resolving `MCP server <name> is blocked by enterprise managed policy`**

Despite its wording, Claude Code's `MCP server <name> is blocked by enterprise managed policy` message can originate in your own configuration. A `deniedMcpServers` entry that matches the server in `~/.claude/settings.json` or in the project's `.claude/settings.json` is enough to produce it. Look through your user and project settings files for the blocking setting, then change or remove it. If nothing there explains the block, ask your administrator which managed setting is responsible.